Mystery novelists using a plot-brainstorming app sometimes reach a dead end: Claude declines a request, and the app shows nothing further. The developer would like a second model to try the same request.

Claude Platform calls that second model a fallback model, a model that takes over a request after Claude refuses it. Two questions come before any code. One is which models can take over a refused request, and the other is what to change in the request when they do. The Fallback models reference answers both. The developer picks the second model from those that the reference names, rather than guessing, and applies the request changes that it describes instead of assuming that swapping the model name is enough.